**Once my systems are connected to Claude for Financial Advisors, does Anthropic keep an eye on client accounts or place trades?**

Neither, according to the plugin's disclosure. Anthropic says it does not monitor accounts, portfolios, holdings, customers or market activity, and it does not facilitate or execute transactions. It also says it makes no investment decisions, does not act on behalf of clients or users, exercises no discretion or authority over any account or transaction, and provides no ongoing portfolio management or advisory services. On personal details, the disclosure says Anthropic does not consider any person's financial circumstances, investment objectives, risk tolerance, tax status or other personal characteristics when generating outputs.